The Equity Research plugin for Claude is described in its marketplace listing as a way to "Analyze earnings, generate investment ideas, and draft initiating coverage reports using structured equity research workflows." The description names three tasks, covering earnings, investment ideas and coverage reports, along with one method, since the work is done through structured equity research workflows.